**Web search failed. Do I send `is_error` for it?**

*For my own tools I return `is_error: true` on failure. Same for server tools like web search, I take it?*

No, that flag is something you send only for client tools, the ones your code executes. Server tools run internally on the Claude API, so you don't return `is_error` results for them. If one runs into trouble, such as a network issue in the middle of a web search, the API places the error inside that tool's result block. Most of the time, Claude then moves on by trying a different approach or by explaining the problem to the user. To see what went wrong, read the server tool's result block in the response.